**A 404 when naming another organization in the Plugins API**

If an ordinary key asks the Claude API's List Plugin Marketplaces endpoint for an organization other than its own, the response is a 404. The exception is a key scoped `read:org_audit` or `read:compliance_org_data` and created for all of a parent organization's linked organizations, which can read that parent's children. Separately, a key lacking its own organization has to state a target each time. Both rules concern the `organization_id` query parameter of `GET /v1/organizations/plugin_marketplaces`, which Claude Enterprise organizations use.